**Q: I thought `create()` in Anthropic's PHP library would give me back a string with Claude's answer. Where is the reply?**

The call returns a message object, not a string. In the Anthropic SDK for PHP, you read Claude's reply from the `content` property of the object that `$client->messages->create()` returns. Store the result in a variable and access `content` with the arrow operator:

```php
$message = $client->messages->create(
  maxTokens: 1024,
  messages: [['role' => 'user', 'content' => 'Hello, Claude']],
  model: Model::CLAUDE_OPUS_5_6,
);

var_dump($message->content);
```

PHP's `var_dump()` prints the value with its structure, so you can inspect what came back. The snippet assumes that `$client` is an `Anthropic\Client` and that `Anthropic\Messages\Model` has been imported.